Three cofounders of a language-exchange app disagree about which Claude model should correct users' sentences. One wants the smartest answers, one wants replies that feel instant, and the third watches the monthly bill.

Their argument matches how Claude Platform frames the decision. The "Choosing the right model" guide, at https://platform.claude.com/docs/en/about-claude/models/choosing-a-model, treats model selection as weighing capabilities, speed, and cost.

Published figures give them something concrete to weigh. Claude Sonnet 5.6 has Fast comparative latency at $2 input and $10 output per million tokens. Claude Opus 5.6 is Moderate at $4 / $20, Claude Fable 5.2 is Moderate at $8 / $40, and Claude Haiku 5.5 is Fastest, priced from $0.10 / $0.50. Those latency labels are relative to the current lineup, and actual latency depends on prompt length, output length, and thinking effort.